**Which SSH connection Claude Desktop selects by default**

With local Code sessions turned off, a Claude Desktop user who hasn't chosen an SSH connection, and hasn't added one in the app, has one selected automatically: the pre-configured connection that comes first. Claude Code's entries are counted before those in the Claude Desktop configuration. An administrator who pre-configures connections should make sure the top spot goes to a host that is allowed and usable by all of these users, by ordering the `sshConfigs` entries accordingly.